**Q: Replay Theater was tested on Claude Code 2.1.280, so that's the minimum version I need, yes? Anything else to set up?**

No, the stated requirement is higher. The Replay Theater mod requires Claude Code 2.1.287 or later, where mods load by default. Version 2.1.280 is the one it was built and tested on, and `claude plugin validate` passes on 2.1.285, but neither is the listed minimum.

The other requirement is a terminal. There, the replay pane is placed inline above the prompt, or docked to the right in the fullscreen layout. Beyond that the mod needs no environment variables and no configuration.